The ip-legal cold-start-interview skill, from Anthropic's claude-for-legal repository, sets out follow-up steps once the practice profile is written. Claude is told to show a summary rather than the whole profile and ask what it got wrong, and to offer a test clearance on a proposed mark. It also proposes starter skills based on what the user said hurts: the cease-and-desist skill if enforcement is slow, the portfolio tracker (pulling everything due in the next 90 days) if renewals sneak up, and the OSS (open source) compliance skill if open source is a mess.